An upgrade looks easy to the developer of an aquarium's exhibit-caption tool. Claude already uses the aquarium's RSA key named `captions-key` in Azure, and she intends to rerun the creation command under the same name with AES settings.

She shouldn't run it. In Azure Key Vault, giving `az keyvault key create` a name already used in the vault adds a new version to the existing key, so her command would add an AES version to the RSA key. For customer-managed encryption keys (CMEK) with Claude, moving an existing key to AES isn't currently supported, and an RSA key in use for CMEK must not get an AES version. RSA keys remain supported, so `captions-key` can stay as it is. Any new key she creates needs a name that no other key in the vault uses.